**Running several copies of one subagent**

Fanning a search out across many sources doesn't require a separate saved agent for each source. A lead agent in Claude Managed Agents (beta) can call multiple copies of a single listed researcher, bounded by the session's thread limit. What is capped separately is the number of different agents it may name: at most 20 unique ones for delegation, and at most 20 for dynamic workflows, counted apart. Those two allowances belong to `subagents.predefined_agents` and `workflows.predefined_agents`, under the `multiagent_20261001` type (not available on Amazon Bedrock).